Intent and judgment calls belong to the person, while capability comes from Claude. That division of labor describes how to use the Small Business plugin, which is available on Pro, Max, Ultra, Team and Enterprise plans. In practice the person does two things. They state the job plainly enough for Claude to select the fitting skill (the plugin's instructions for a particular task), and they remain engaged during the work, reviewing whatever Claude has staged ahead of its going out.